**Where `"vault_credential_deleted"` appears**

A Claude API response containing the string `"vault_credential_deleted"` is the confirmation that a credential has been deleted from a vault. The beta Delete a Credential endpoint, `DELETE /v1/vaults/{vault_id}/credentials/{credential_id}`, produces it. The string is the value of the `type` field in the returned object, whose name is `BetaManagedAgentsDeletedCredential`.